**I want to print Claude's thinking and its answer in one loop in C#, without two LINQ passes. Is there a tidier way to tell the blocks apart?**

Use the `TryPick*` methods in the Anthropic C# SDK. Each `ContentBlock` in a response is a union of block variants, and these methods narrow it to one variant through an `out` parameter. They are the alternative to `.Value` with `OfType<T>`. Given a `response` from `client.Messages.Create`:

```csharp
foreach (var block in response.Content)
{
    if (block.TryPickThinking(out ThinkingBlock? t))
    {
        Console.WriteLine($"[thinking] {t.Thinking}");
    }
    else if (block.TryPickText(out TextBlock? text))
    {
        Console.WriteLine(text.Text);
    }
}
```

Any `ThinkingBlock` items precede the `TextBlock` in `response.Content`, so this loop prints the thinking first and the answer after it.